**Q: Someone on my team says Anthropic actually recommends having a model rewrite a neglected little library so we can drop it. That sounds odd to me. Is it true?**

A: It's true, under specific conditions. Anthropic's "Zero Trust for AI Agents" guide calls the practice "AI vendoring." It applies to small dependencies that score poorly on OpenSSF Scorecard, an automated dependency health scorer, and that are not actively maintained. In those cases a frontier model reimplements the subset of functionality you actually use, which the guide says is often safer than continuing to depend on the package.

The guide's instruction is to treat this "as a standard response to an unhealthy dependency, not an exotic workaround."